Does adding the `anthropic-beta` header to a message or token-counting request call for a new permission on Claude Platform on AWS? It does not, because the AWS IAM action for a route authorizes its beta variant too. For an app that does nothing beyond those two tasks, message requests to `POST /v1/messages` are checked against `aws-external-anthropic:CreateInference`, while token counts at `POST /v1/messages/count_tokens` are checked against `aws-external-anthropic:CountTokens`, with or without the header.